The engagement census checks whether a Claude app's scaffold instructions, the prompt lines that dictate how the work is carried out, are actually being followed. It runs on transcripts that already exist. For each instruction, identify the artifact it demands and count how often that artifact appears. Typical artifacts are plan-file writes, forced reasoning blocks, capped or repeated reads, per-edit suite runs and narration phrases. In a cost-reduction search, the census comes before any trimming or editing of those instructions.